Grace, a recent graduate studying for the bar, worries about memorizing a majority rule when her own state does something different. She wants each practice question to say which kind of rule it tests.

The `--mbe` flag of the `session` skill, in the law-student plugin of Anthropic's claude-for-legal repository, covers this. It is the default method for bar prep subjects, so Grace gets it on those subjects even without typing the flag. The skill loads another skill from the plugin, `bar-prep-questions`, and runs N MBE-style questions, where N is the count she asked for. It applies the `## Jurisdiction handling` section of `bar-prep-questions` and labels every question either `[UBE/majority]` or `[state-specific]`.

```
/law-student:session Evidence 10 --mbe
```